After a violation made up of one incident or a series of actions, a participant can be warned and told to avoid the people involved for a specified period. Unsolicited contact with those who enforce the Code of Conduct is also ruled out, and the limit holds on external channels such as social media as well as in community spaces. A temporary or permanent ban may follow if the terms are broken. The Code of Conduct of the GitHub repository anthropics/claude-tag-plugins lists this as its second enforcement level, Warning.